**Q: My checks pass in the "Ship Your First Managed Agent" workshop and now I want to experiment. What can I customise?**

After a part passes, you can ask the coding agent for an optional change, and it makes the edit for you. The workshop's `AGENTS.md`, in Anthropic's anthropics/cwc-workshops repository, names one target per part:

| Part | What it controls | File |
|---|---|---|
| 1 | What the commander is told | `prompts/commander.md` |
| 2 | How an investigator is briefed and what it hands back | `prompts/investigator.md` |
| 3 | What the team already knows | `memory-seed/*.md` |
| 4 | What the postmortem must contain and how it should look | `skills/postmortem-report/SKILL.md` |

The commander is the incident commander, and the investigators are the agents that each take one on-call page.